Describing an OAuth authorization server to self-hosted Claude Managed Agents takes two values at minimum: its issuer URL, copied exactly from its metadata into `issuer`, and the `urls` field. A third, `client_id`, is added only if that authorization server calls for a registered client, and it comes without a secret, since authentication rests on the agent identity signing key. The fourth, `allowed_step_up_scopes`, is optional too. No defaults apply. Together the fields form one entry of `agent_identity.wag.authorization_servers`.